**Can I reproduce `content_sha256` myself?**

*Does the Claude API trim or normalize a memory's text before hashing? I'd like my local hash to match the server's.*

The server applies no normalization. In the Claude API's beta memory stores, `content_sha256` is the SHA-256 digest of the UTF-8 bytes of the memory's `content`, written as 64 lowercase hex characters. Hash the same bytes and you get the same value, for example in Python:

```python
import hashlib
digest = hashlib.sha256(content.encode("utf-8")).hexdigest()
```

That digest has two uses. Compare it with the field on the memory object to check whether your local copy is stale, and supply it as the value of a `content_sha256` precondition when you update the memory. The field is present whether `view` is `basic` or `full`.